Something a doctor can read in a page, structured from three inputs (a long medical history, lab results and daily conversation), is the means by which one company hopes to compress the time patients spend waiting for a diagnosis. That company is Juno, maker of a Claude-based health assistant for chronic illness. Anthropic's customer case study presents the shorter timeline as an aim Juno is working toward.